# Prompt Engineering as an Iterative Cycle

Claude Academy's course Claude with Google Cloud's Vertex AI defines prompt engineering as improving a prompt you have already written so that it produces more reliable, higher-quality outputs. The work is iterative refinement. You begin with a basic prompt, evaluate how it performs, and then systematically apply engineering techniques to make it better.

A companion idea is prompt evaluation, which means the automated testing of prompts. Evaluation leads into prompt engineering practices, and structuring a prompt with XML tags is one example of such a practice.

## The five steps

1. **Set a goal.** Define what you want the prompt to accomplish.
2. **Write an initial prompt.** Create a basic first attempt.
3. **Evaluate the prompt.** Test it against your criteria.
4. **Apply prompt engineering techniques.** Use specific methods to improve performance.
5. **Re-evaluate.** Verify that the changes actually improved the results.

## Which steps repeat

The loop consists of steps 4 and 5. After the goal is set, the first prompt is written and its first evaluation is done, you apply a technique, re-evaluate, and go around again until you are satisfied with the performance. A project with three rounds of improvement would therefore run the steps in the order 1, 2, 3, 4, 5, 4, 5, 4, 5.

Each pass through the loop should show measurable improvement in the evaluation scores. Step 5 exists to check for that improvement, so an edit counts as progress when the re-evaluation confirms it.